Two teams at an architecture-software company plan upgrades in the same sprint. The permit-review agent currently runs on Claude Fable 5.1, and the materials-estimate tool runs on a Claude Opus model. Both will move to Claude Fable 5.2 (`claude-fable-5-2`), and the lead is drafting a checklist from memory of what might break.

The Claude Fable 5.2 migration guide serves both teams. It lays out what changes along two paths: moving from Claude Fable 5.1, and moving from a Claude Opus model. Each team follows the path that matches its starting model, at https://platform.claude.com/docs/en/models/fable-5-2/migration-guide. Some points belong on the checklist either way. On Claude Fable 5.2, adaptive thinking can't be turned off, `tool_choice` types `any` and `tool` return a 400 error, and `temperature`, `top_p` and `top_k` should be omitted.